`mongodb-schema-design` is a skill in the MongoDB Atlas (Managed MCP) plugin for Claude. It covers MongoDB schema design patterns as well as anti-patterns. Its description names four occasions for using it: designing data models, reviewing schemas, migrating from SQL, and troubleshooting performance issues that are caused by schema problems.